**`.with_raw_response`: three fixes for 1.x**

`.with_raw_response` code needs three edits under the `anthropic` Python SDK 1.x. First, `.text` becomes `.text()` and `.content` becomes `.read()`, in sync and async code alike. Second, async code puts `await` before `parse()`, `json()`, `text()` and `read()`. Third, annotations that name `LegacyAPIResponse` are replaced. In the lines below, `raw` is the object returned by a `.with_raw_response` call.

```python
raw.text      # 0.x
raw.text()    # 1.x
raw.content   # 0.x
raw.read()    # 1.x

data = await raw.json()   # 1.x, async
```